Kwame manages cloud accounts for a news agency. He submits one request assigning buckets to several regions for Claude on Google Cloud's Agent Platform, including a bucket in a newly created project. The response is HTTP 400, and he can't tell at first whether the region or the project is at fault.

The Claude API beta endpoint Update Google-Managed Project Data Controls, `POST /v1/organizations/providers/google/projects/{project_number}/data_controls`, tells him in `error.details.error_code`.

The code `gcp_project_not_verified` (HTTP 400) means the organization has not proved that it owns the Google Cloud project holding the key or bucket. Kwame would need to prove ownership of the new project, or use a bucket in a project already proved.

The code `region_not_supported` (HTTP 400) means the request names a region code that the control does not take from this organization. He would then correct or drop that entry.

In both cases the message names the field.